`search_academy` is an MCP (Model Context Protocol) tool that lets an AI client search Claude Academy, Anthropic's learning site. Where the tool ranks results by meaning, the searches an AI client makes with it go to Google Cloud, one of Anthropic's service providers. The user's organization makes no difference to this, because the MCP server is unauthenticated.